# Troubleshooting: No Thinking Block in a Claude Tool Loop Response

**Symptom:** A Claude API request inside a tool loop succeeds, but the response lacks a `thinking` block or contains no reasoning.

**Claude found no need to think.** The need is judged afresh for every request, so the block before a call or the block after a result can be absent. This is most plausible late in the loop: the request right after user input typically does most of the reasoning, and one that merely processes tool results can skip thinking. Raising effort does not guarantee a block, because skipping is possible even at `xhigh` and `max`.

**The tool call was forced.** With adaptive thinking, a `tool_choice` of `any` or `tool` works, but the response opens directly with the call and includes no thinking block. Models that don't support forced tool use behave differently and reject it on every request.

**The `thinking` setting changed partway through.** A whole tool loop is one assistant turn, and a turn runs with one setting. When the setting differs between a tool call and its result, no error appears. The API serves that request with thinking off and can strip thinking blocks that would make the turn invalid. Cached messages miss as well. Let the loop finish, then change `thinking` for the following turn.

**The thinking type excludes reasoning.** Under `"between_tools"`, Claude does no reasoning before the first call or after a result, although progress updates come back with text. Under `"disabled"`, no thinking appears at either point.

To confirm whether Claude thought on a given request, inspect the response for `thinking` blocks.